An administrator who has hand-built a GitHub App on a GitHub Enterprise Server (GHES) instance needs its app ID, client ID, client secret, webhook secret and private key ready, along with the instance's hostname and a display name for the connection. A port, a custom CA certificate and read replica hostnames can be supplied too, but none of those three is required. All of these values go into the manual setup form behind **Add manually**, which links GHES to Claude Code for organizations on Team and Enterprise plans.